Every night, a developer at a regional newspaper group exports group-wide login records and forwards each newsroom its share by hand-written rules. The newsrooms are linked organizations under the group's parent organization, and each already has a key limited to itself.

The forwarding job repeats work that the Compliance API Activity Feed (`GET /v1/compliance/activities`) already does. A sign-in, a sign-out, or one of certain setting changes is recorded once for the parent organization, and the feed adds a copy for each linked organization that it applies to. A key restricted to one organization reads that organization's copies.

Each copy has an `id` of its own, and its `organization_id` names the organization that it was copied to. Matching on `id` therefore won't pair a copy with the original. Copies aren't backfilled, and activities from before December 2026 have none.